Shift leads at a bakery rarely finish the long handover document that the night crew leaves behind. It is a text file published by the bakery's Model Context Protocol (MCP) server, and the developer wants Claude to condense it each morning.

MCP calls such a published document a resource. The Anthropic Python SDK's client-side MCP helper `mcp_resource_to_content` converts a resource into a Claude API content block, which can sit in a user message beside a text instruction. Read the resource with the app's own initialized session, `mcp_client`, and send it through `client`, an `AsyncAnthropic()` instance:

```python
from anthropic.lib.tools.mcp import mcp_resource_to_content

resource = await mcp_client.read_resource(uri="file:///path/to/doc.txt")
response = await client.beta.messages.create(
    model="claude-opus-5-6",
    max_tokens=1024,
    messages=[
        {
            "role": "user",
            "content": [
                mcp_resource_to_content(resource),
                {"type": "text", "text": "Summarize this document"},
            ],
        }
    ],
)
```

An unsupported content type or MIME type makes the conversion fail with `UnsupportedMCPValueError`.